Soil sensor readings pile up as CSV files on a machine at an agricultural co-op. A developer has started a worker on that machine to run the sandboxes for self-hosted Claude Managed Agents, and now wonders how the agent gets the readings and how its irrigation summary comes back.

With a worker that you start, the exchange happens through the sandbox's working directory, the folder where the agent keeps its files. No API serves that folder, so the co-op's own code handles both directions:

1. Copy the CSV files into the working directory.
2. Send the message that asks the agent to analyze them.
3. Afterward, read the summary from the same directory.

The order matters: the files go in before the message is sent. This method is for workers that you start. Sandboxes on Kubernetes or Docker Compose move files through Git repositories, uploads or the Files API.